A Claude data export covers the user's Claude profile, their hearts, and a list of the artifacts they added or asked to add to their profile or to Explore. Each heart in the export shows when the user gave it. The artifact's link appears with the heart as well, provided the artifact is still public.